Control over what AI can access, approve and spend is what one Claude Marketplace listing offers to operations, finance, marketing, IT and project management office (PMO) teams, in Anthropic's description of November 4, 2026. The agents operate within projects, boards, docs and meetings, taking owners and deadlines as their context. They come from the partner monday and are called monday agents.